**Q: If I'm in restrictive mode and leave `connectors:` blank in the legal-builder-hub allowlist, any skill that needs an MCP server gets refused. Have I got that right?**

Yes. In the `allowlist.yaml` file of the `legal-builder-hub` plugin (anthropics/claude-for-legal), the `connectors:` field stays empty unless you provide a list of approved MCP server URLs. Under `mode: restrictive`, an empty list means that skills declaring any connector are refused. The `cold-start-interview` skill prompts for this during setup: "Restrictive mode needs a connector allowlist — paste approved MCP server URLs, or I'll leave it empty and skills declaring any connector will be refused." To install such skills in restrictive mode, supply the approved URLs.